Wrong scopes, meaning the wrong permissions on an app's authorization, are one of the common pitfalls when sending a message through the Zoom Team Chat API. That warning comes from the team-chat skill of the Zoom plugin, the partner-built Claude plugin in anthropics/knowledge-work-plugins on GitHub, which lists it beside the requirement that the target channel be one the user can access. For messages sent as the authenticated user, the scope the skill says to use is `chat_message:write`.